**"I'll pick one now and flip it later"**

In a hurry before a demo, a developer at a solar-installation firm is linking a Google Cloud project in Anthropic's Verification Portal. The portal asks what the project is used for, and he plans to click either answer and correct it in the settings next week.

That plan fails on two counts. He can't correct the answer himself, since changing it later requires Anthropic support. The answer also has consequences, because some access levels work only with **Internal use**.

He should choose by what the project actually does. An assistant, coding help, or data analysis for himself or his team is **Internal use**. A product or service used by people outside the business, such as a quote explainer for homeowners, is **Customer use**, even if it's free or those homeowners can't prompt the model.